One listener per helper was the plan for a restaurant-supply ordering app. Its lead agent delegates to helpers for produce, dairy and dry goods, and the developer feared missing a helper's request to approve an order or query the stock system.

A single listener is enough. In a Claude Managed Agents (beta) multiagent session, each subagent runs in its own thread, but whenever one needs the client, the request is cross-posted to the primary thread. This covers tool calls paused for approval (under `always_ask`, or under `auto` with no determination) and calls awaiting a custom tool result. The event's `session_thread_id` identifies the thread it came from, so watching the session stream suffices.

One case stays off that stream: a call that the server denies under `auto` isn't cross-posted. It appears only on the subagent's own thread stream, and the subagent keeps running.